**A login prompt about once a month**

Tomás uses Claude in Outlook every working day, yet roughly every four weeks it asks him to log in again. He files a ticket, assuming that daily use ought to keep him signed in.

Nothing is broken. In Claude for M365, a sign-in with a claude.ai account expires 27 to 30 days after the user signed in, and frequency of use does not change that. The rule also covers sign-ins to an organization that manages the add-in from the Enterprise Admin Console. When the period ends, Tomás simply signs in again.

A sign-in may also end earlier. That happens, for example, when it is revoked, or when Tomás signs out in another Claude task pane that shares the same storage.